# Pre-flight checklist before your first request to self-hosted Claude Managed Agents

Work through these items in order before calling a self-hosted Claude Managed Agents server.

**1. The product is available to you.** Access is by request, through your Anthropic account team. If a Claude Console organization you belong to already has it, sign in to the Claude Console and switch to that organization.

**2. A server is running.** Either start the quickstart stack or deploy on Kubernetes.

**3. You can get into that server.** When another person or team runs it, they give you the address and the way to authenticate, which may be single sign-on.

**4. The `ant` CLI is current.** Install its latest version.

**5. You have picked a way in.** Code reaches the server through the official SDK, cURL, or `ant`. If you would rather create agents and run sessions in a browser, the server's own console does that.

**6. The address and key are in your shell.** On the quickstart stack, the server is at `http://127.0.0.1:8400`, and its server API key is stored in `.env` as `CMA_SERVER__API_KEY`. Change to the directory containing `.env`, then run:

```bash
export ANTHROPIC_BASE_URL=http://127.0.0.1:8400
export ANTHROPIC_API_KEY=$(grep '^CMA_SERVER__API_KEY=' .env | cut -d= -f2)
```

Use a terminal kept for this server, and don't run Claude Code or `docker compose` there, as they read these variables too.

**7. On Kubernetes, the port-forward is still up.** The variable names are the same two as above, and the port-forward must stay running while you work.

With these done, an `ant` command such as `ant beta:agents list` goes to your server.